Setting `MaxRetries` changes the retry count in the Anthropic C# SDK from its default of two. The property can be set at either of two levels. In the client's initializer, it configures the `AnthropicClient` itself:

```csharp
using Anthropic;

AnthropicClient client = new() { MaxRetries = 3 };
```

Inside `WithOptions`, it configures one method call and leaves the original client unchanged. Here `parameters` is a `MessageCreateParams` instance:

```csharp
var message = await client
    .WithOptions(options => options with { MaxRetries = 3 })
    .Messages.Create(parameters);
```